To have the Go SDK execute a custom tool such as `runTests` for a Claude Managed Agents session, list the tool in an options struct and pass it along with the session ID and `runCtx`, the cancellable context shared with your event loop. Defer the close of the value you get back. The struct is `anthropic.SessionToolRunnerOptions`, and the beta method that builds the session tool runner is `NewToolRunner`.

```go
opts := anthropic.SessionToolRunnerOptions{
    Tools: []anthropic.BetaTool{runTests},
}
runner := client.Beta.Sessions.Events.NewToolRunner(runCtx, session.ID, opts)
defer runner.Close()
```